Detailed control over an AI's formatting comes from spelling out each preference in the prompt. A sample instruction from Anthropic does this for reports and analyses: it requests flowing prose in complete paragraphs and permits lists only for truly discrete items or on the user's explicit request. One of its lines reads:

```
Reserve markdown primarily for inline code, code blocks, and simple headings.
```

The sample appears in the November 10, 2025 article "Best practices for prompt engineering for 2026", where it illustrates the method headed "Be explicit about formatting preferences".